An institutional salesperson wants one short block in a new-coverage report that tells clients where the stock trades, where the analyst thinks it is going, by when, and what could move it. The initiating-coverage skill's report template, in the equity-research plugin of Anthropic's anthropics/financial-services repository, calls this block Price Target & Recommendation:

```
Current Price:              $XX.XX ([Date])
Price Target:               $YY.YY
Upside/Downside:            ZZ%

Recommendation:             BUY / HOLD / SELL
Time Horizon:               12 months

Catalysts:
• [Near-term catalyst with timeframe]
• [Medium-term catalyst with timeframe]
• [Long-term catalyst with timeframe]
```

The current price carries its date, upside or downside is a percentage, and the horizon is 12 months. All three catalysts need a timeframe. The repository's README states that its agents draft work product for review by a qualified professional and do not make investment recommendations, so this block is staged for human sign-off.